**`CLAUDE_CODE_SESSION_ACCESS_TOKEN` versus the plain identity variables**

`CLAUDE_CODE_SESSION_ACCESS_TOKEN` is the choice when a downstream service needs independent cryptographic proof of who created a Claude Code session, without trusting the runner's environment. The plain creator-identity variables, such as `CLAUDE_RUNNER_ACCOUNT_EMAIL` and `CLAUDE_RUNNER_ACCOUNT_ID`, fit orchestrator-side decisions like selecting a machine image. This applies to self-hosted environments, in public beta on Team and Enterprise plans. By default, a session behind a self-hosted Agent Proxy gets a token that works only through the proxy, so register the runner directly if services must verify it.